A developer chasing "missing Zoom Apps APIs" in a standalone browser page has likely picked the wrong SDK or runtime, according to the Zoom Apps SDK preflight runbook in the partner-built Zoom plugin for Claude. The choice turns on where the code runs. To put Zoom meeting UI inside a developer's own website or app, the right tool is the Meeting SDK. For an app that runs inside Zoom client contexts, it is the Zoom Apps SDK. The runbook calls this rule its SDK Selection Guardrail.